**Q: I'm calling Claude through the Anthropic Python SDK and want to read the `request-id` response header, but I only get a message object back. Where did the headers go?**

Call the method through the `.with_raw_response` property, which exists on resources such as `client.messages` and on the client itself. You then receive the raw HTTP response, including headers and other metadata.

```python
from anthropic import Anthropic

client = Anthropic()

response = client.messages.with_raw_response.create(
    max_tokens=1024,
    messages=[{"role": "user", "content": "Hello, Claude"}],
    model="claude-opus-5-6",
)

print(response.headers.get("request-id"))
message = response.parse()
print(message.content)
```

The message is still available: `response.parse()` returns the same object that `messages.create()` would have returned, so one request gives you both the header and the content.